**Writing a runbook for installs that aren't identical**

A theater company's sysadmin is drafting one runbook for several Claude connections. One was installed as `box-office`, one is managed with Kustomize, and one runs on a lone Docker host. He needs to know what the standard commands take for granted.

The steps for a Claude Enterprise MCP tunnel share four defaults, which apply unless a step says otherwise:

- Helm commands use `values.yaml` and the name `mcp-tunnel`.
- Docker Compose commands run in the install's deployment directory.
- An install with another install name puts that name wherever `mcp-tunnel` appears in its steps and commands, linked pages included.
- Argo CD and `kubectl apply` (including Kustomize) installs follow the Helm instructions wherever their own tool has none.

For the box office install, the rollout check becomes:

```bash
kubectl -n box-office rollout status deployment/box-office
```